Two configuration mistakes cause the Claude API to answer a web search request with a 400 error. One is listing sites to include and sites to exclude on the same tool. The other is localizing results with a country code that the API does not support. To fix the first, keep either `allowed_domains` or `blocked_domains` and delete the other. To fix the second, put a supported two-letter ISO 3166-1 alpha-2 code, such as `US`, in the `country` field of `user_location`, the object that localizes search results.